**Q: We tuned prompts on Claude Sonnet 5.5 with all defaults. If I point the same bare request at Claude Sonnet 5.6, is it the same setup?**

No, the default `effort` differs. A request to Claude Sonnet 5.5 that sets nothing runs adaptive thinking at effort `high`. Claude Sonnet 5.6 lowers the default to `medium`, so the identical request lands one level down. To compare the two models at the same named level, set `effort` explicitly in both requests.

A related catch applies one version earlier. Sonnet 5.5 recalibrated its effort levels relative to Claude Sonnet 5, so a level that you chose while testing on Sonnet 5 deserves a fresh evaluation on Sonnet 5.5 even though its name is unchanged.